# How to prepare a Bedrock Mantle deployment of Claude Desktop for February 16, 2027

Claude Code, which runs Claude Desktop's sessions, includes a built-in safety check that reviews Auto mode actions when the model provider doesn't. It ends for all organizations on February 16, 2027, at 10 AM Pacific Time (18:00 UTC). Administrators of Claude Desktop on 3P (third-party inference) with Amazon Bedrock Mantle should finish these steps before then.

1. **Test every selectable model.** For each model that users can pick, follow the procedure "Test Auto mode checks on one device", beginning at the step **Start a Code session in Auto mode**.
2. **Ignore one setting.** Skip any instruction about **Server-side Auto mode checks**. That setting does nothing with the Mantle provider.
3. **Read the diagnostic report.** A model passes when the report contains a `verdict` line and contains no `no_verdict` line. Both conditions must hold.
4. **Read "gateway" as "proxy".** Where the test's results table says to check a gateway, check the proxy that you set with a base URL key, if you use one.
5. **Update SSH hosts first.** This applies if you install Claude Code on SSH hosts yourself.
6. **Update every device.** Install Claude Desktop 19.9903.1 or later. Once the built-in check has ended, turns in Auto mode can fail on older versions.
7. **Handle models that still get no review.** If the provider doesn't review actions for a model that your users need by the time the check ends, turn off **Allow Auto mode** (`autoModeEnabled`). Auto mode disappears from the Claude tab and the Code tab after each user quits Claude Desktop and opens it again.